Sending both a routing header and a tenant header to an LLM gateway (the proxy between Claude Code and the model provider) from a settings file means fitting two pairs into one JSON string, which cannot break across lines. Separate them with `\n` in the value of `ANTHROPIC_CUSTOM_HEADERS`, inside the file's `env` block:

```json
{"env": {"ANTHROPIC_CUSTOM_HEADERS": "X-Org-Route: prod\nX-Tenant: example"}}
```

Claude Code treats names such as `X-Org-Route` and `X-Tenant` as headers needing approval. If the file is a project settings file, Claude Code's rules on when `env` values get applied govern these headers.